**Claude Code's session quality survey and model training**

The session quality survey, Claude Code's "How is Claude doing this session?" prompt, is kept separate from model training. Responses to it cannot be used to train Anthropic's AI models, and they leave the user's data training preferences unchanged. Both points also cover session transcripts that a user submits through the optional follow-up question that may appear after the rating prompt.